**Q: We reach Claude Code's models through a company gateway. I was told that the keyboard shortcut for effort doesn't work in that setup, and that we can't see what each level costs. Has that changed?**

Both changed in Claude Code 2.1.359 (January 5, 2027). The release added Shift+Up/Down for changing effort behind a gateway too. The shortcut works there with Opus 5.5, Sonnet 5.5, Haiku 5.5, Fable 5.1 and later versions of each, so check which model your gateway session uses.

As for cost, the same version added the cost of each `/effort` level on Bedrock, Vertex AI, Foundry and gateways. You can compare the levels' costs before you pick one.